**Questions and answers: using Claude Opus 5.5 to evaluate a biotech company**

*Can Claude cover the science and the finances in one analysis?*
Yes. Claude Opus 5.5 works across SEC filings, clinical trial protocols and patent documents simultaneously. It evaluates the science, models the financials and reasons about how the documents depend on each other.

*Is there a setting to change first?*
Consider the effort level in the model menu, which determines the depth of Claude's reasoning. Raising it is worthwhile when a financial analysis spans several documents.

*How do I get findings I didn't think to request?*
Include an open instruction, such as "flag anything that changes the investment thesis." Opus 5.5 carries an analysis further before asking for direction, and a request of this kind often turns up issues the user would not have known to search for.

*Can I replace the valuation assumptions with my own?*
In an example analysis, Claude built an .xlsx model in which altering any assumption recalculates pipeline NPV (net present value) and dilution scenarios. Its dashboard switches among scenarios and accepts new values for peak sales, timeline delay, discount rate and probability of success. Your discount rate, probability weights and dilution assumptions determine the per-share estimates.

*Is everything in the memo quoted from the filings?*
No. When Claude cross-references two filings and concludes, for instance, that an extra safety study is likely, the study, its cost and the schedule slip are inferred. Have Claude quote the two passages and explain its reasoning step by step. Then open the cited filings yourself and confirm the wording before you act on the finding.